**`DISABLE_TELEMETRY` in the VS Code extension**

`DISABLE_TELEMETRY` is a variable that the Claude Code extension for VS Code began setting itself in version 2.1.311, released October 26, 2026. The extension was changed to start Claude Code sessions with it set while VS Code's telemetry setting is off. Sessions started this way send no usage metrics, send no error reports and fetch no feature flags.